To know which tool calls are still open in a Claude Managed Agents session, a client pairs result events with call events, and the linking field differs by result type. An MCP result, `agent.mcp_tool_result`, uses `mcp_tool_use_id`. A result of type `agent.tool_result` uses `tool_use_id`, and the client's own `user.custom_tool_result` uses `custom_tool_use_id`. The TypeScript reference loop for this beta API sets the matched call's state to `"closed"`, as below for MCP. The calls themselves come from `agent.mcp_tool_use`, `agent.tool_use` and `agent.custom_tool_use`.

```typescript
if (event.type === "agent.mcp_tool_result") states.set(event.mcp_tool_use_id, "closed");
```